Fix is the fourth and final step of the `/debug` skill in the Engineering plugin from Anthropic's knowledge-work-plugins repository. It asks for three things: a proposed fix that comes with an explanation, consideration of side effects and edge cases, and suggested tests to prevent regression. It follows the Reproduce, Isolate, and Diagnose steps.